Two students share a dorm room and each owns the same pocket device. One is still trying to get his set up for the first time; the other has hers working and keeps tweaking a small game. They want to know which helper fits which job.

Both use the cwc-makers plugin for Claude Code with the M5Stack Cardputer-Adv, and the plugin splits this work between two skills. For him, `/m5-onboard` is the full provisioning playbook: it covers detecting the device, flashing firmware, installing apps and the gotchas along the way. For her, `/cardputer-buddy` handles iterating on apps after onboarding, with push, tail and REPL (an interactive code prompt).

For first-time setup, the intended entry point is still the `/maker-setup` command. Claude also triggers either skill automatically when relevant.